**My wrapper picks a Claude model per call and has to support both Google Cloud offerings. Can it set the model in one spot for both?**

No, the two offerings look for the model in different places. Claude Models on Google Cloud (Anthropic managed) uses the same request format as the Claude API, so `model` is a field in the request body. Claude Models on Google Cloud (Google managed) takes the model from the URL, in this path segment:

```
.../publishers/anthropic/models/{model}
```

A wrapper that builds raw requests therefore needs two branches. For the Anthropic managed offering, changing models means changing the body. For the Google managed offering, it means changing the `{model}` part of the Agent Platform URL, which ends in `:rawPredict` or `:streamRawPredict`.